Picture two services hosted on Cloud Run. One sends requests to the Claude API, while the other uses Claude Models on Google Cloud (Anthropic managed). Only the first is a candidate for trading its Google identity token for a temporary Claude API access token, the arrangement known as Workload Identity Federation (WIF). The second service can leave WIF out altogether, since Google Cloud credentials are what it presents to authenticate.